**Q: I'm building a settings screen with a "skip up-front thinking" toggle, and I'd like to grey it out for models that can't do it. Where does that information live?**

The Models API carries it. From October 15, 2026, its responses included `capabilities.thinking.types.between_tools`, which reports whether a model accepts this setting, the one that turns off up-front thinking:

```
thinking: {type: "between_tools"}
```

Both endpoints return the field:

```
GET /v1/models
GET /v1/models/{model_id}
```

Use the list call to fill in the toggle state for every model at once, or the single-model call when the user picks one. Enable the toggle only where the field shows that the model accepts `between_tools`.